**I thought scheduled jobs in Claude Tag were only for summaries. What I really need is something that catches items slipping past their deadlines. Is that out of scope?**

No, summaries are only one option. Claude Tag routines, the recurring tasks that Claude runs on a schedule and posts in a channel, also include regular checks. In a regular check, Claude reviews what is pending, flags anything that is overdue or at risk, and surfaces patterns that matter. That covers your deadline case: you could ask @Claude to go through the pending items every weekday morning and post the overdue and at-risk ones. The other two types of routine are weekly or daily reports and continuous monitoring of a channel or repository.